To see that a subscription was renewed, and on what terms, an administrator can query the Claude Compliance API with `GET /v1/compliance/activities`. The plan being renewed into, such as team, is reported in `plan_type`, and an interval such as monthly or annual is reported in `billing_interval`. Either value may be missing or null, since both fields are optional. Renewal entries have the type `subscription_renewed`.